Asked "Review all four accounts, which needs attention first?", the agent in the Agent SDK workshop's account-intelligence breakout from Anthropic should put A-2201 at the top even though its metrics are strong. It should also spot the expansion opportunity in INT-0876 for Glasswick Content Works (A-1908) and easily call Azurite Clinical Networks (A-3340) at risk. For A-2201 alone, the starting prompt should catch the departing executive sponsor, and a prompt cut down to "summarize the account" should miss it. These expectations make up the breakout's validation checklist.